A Messages API conversation is rejected when an assistant message's tool requests and the user message that answers them fail to match. A Model Context Protocol (MCP) client avoids this in two ways: it sends Claude's reply back unmodified, without stripping thinking blocks, and it gathers the results for every `tool_use` block of that reply into a single user message. In the 2026-07-28 Python MCP client tutorial, which calls `claude-haiku-5-5`, this logic lives in `process_query`, whose loop resends the history while tools are still being requested.

```python
for turn in range(MAX_TOOL_TURNS + 1):
    response = self.anthropic.messages.create(
        model=ANTHROPIC_MODEL,
        max_tokens=MAX_TOKENS,
        system=SYSTEM_PROMPT,
        messages=self.messages,
        tools=self.tools,
    )
```